For an up-to-date account of how hill-climbing a Claude-powered app on a fixed eval is going, the model writes an executive summary, replaces it once each round finishes and produces a final version at the end. That file is `narrative.md`. For the meaning of a score such as `pass` or `quality`, a separate markdown rubric holds free-text explanations that the full viewer displays. That one is `metrics.md`. Both are top-level files in the default `.claude/hillclimb/<flow>/` directory.